It is Kenji's first month as a junior developer, and his reviewer has asked for something easier to follow than a bare diff. He has Claude Code open and wants to know how to get a shareable page out of it.

He needs an artifact, the live web page feature that Anthropic announced for Claude Code on June 18, 2026. To create one, a user asks the session for an artifact or simply asks for something visual. Anthropic's sample request fits Kenji's case:

```
Make an artifact walking through this PR — the diff, the reasoning, and what I tested.
```

Claude Code builds the page and gives him a link, which opens in a browser or in the desktop app. He shares the page with his reviewer from its header, and later updates publish to the same URL automatically.